**Q: I typed `"true"` as a string for `allowManagedModsOnly` in Claude Code's managed settings. That gets ignored, right?**

It doesn't. Both `allowManagedModsOnly` and `forceHotReloadPrompt`, options of the built-in `sec-default` plugin, are on unless absent or `false`. A mistyped `"true"` or `1` still turns them on.

The mistake that does disable the option is a value the settings schema rejects, such as `null` or an object. If one appears in this plugin's entry or in any other `pluginConfigs` entry, the Claude Code CLI ignores the whole `pluginConfigs` key with a settings warning, and the option reads as unset. From a host that passes `--managed-settings`, `allowManagedModsOnly` is still read where the rejected value is another one.